**Q: Who picks meeting times and decides which proposals get attention first in the MCP Progressive Disclosure Working Group? Is it all put to a vote?**

No vote is needed for either. The WG Leads of the Progressive Disclosure Working Group decide meeting logistics and scheduling on their own authority, and they set proposal prioritization within the group autonomously too. The group, part of the Model Context Protocol (MCP) community, explores how MCP primitives (Tools, Resources, Prompts and Tasks) might be organized beyond the protocol's flat lists. Consensus and Core Maintainer approval apply to other decisions, such as technical design and spec changes, but the calendar and the order of proposals belong to the leads.